Under the sandbox-per-session pattern of Claude Managed Agents, no two sessions share a self-hosted sandbox. A fresh one is created for every session, and it can be given a filesystem, resource limits, and network controls of its own. The pattern belongs to Managed Agents, a beta feature available on the Claude API and on Claude Platform on AWS, whose beta header is `managed-agents-2026-04-01`.